**Partial results when paging through a large Zoom account**

Code that pages through Zoom REST API data for a large account should always be written defensively, so that it copes with partial results, meaning responses that hold only part of the data. The condition attached to this advice is the size of the account. It comes from the partner-built Zoom plugin for Claude in the anthropics/knowledge-work-plugins GitHub repository, where it appears in the "Pagination" part of the troubleshooting file `common-issues.md`.